An irrigation controller for orchards shows the badge "paused" whenever its agent has unanswered valve checks, and it queues the grower's messages until all the checks return. After the team enabled async tools in Claude Managed Agents (beta, header `managed-agents-2026-04-01`), the agent was seen working under that badge.

Both habits rest on an assumption that no longer holds. With async tools, the agent keeps working while its tool calls run, and an idle event with `requires_action` doesn't mean that everything is frozen until every call has an answer. The thread can go `running` after only some of the client's answers, or with no input from the client. The queue is unnecessary too: the client can send the grower's `user.message` while calls are open. The agent can respond before a call's result arrives, although the client shouldn't rely on that order.